**Q: My MCP proposal might come up at a Core Maintainer review meeting soon. How will I find out, and is there anything I'm supposed to do beforehand?**

You will be invited. Two weeks before the meeting, the Model Context Protocol release managers select ready proposals together with the Core Maintainers, then publish the agenda and links to the proposals. They invite each proposal's authors, along with its working group lead or sponsoring Core Maintainer.

Your work comes in the week before the meeting. Reviewers leave comments on the pull request for your SEP (the formal MCP proposal) during that week. As an author, you and your sponsor respond to those comments and identify the questions that need discussion at the meeting.